**Briefing: the AWS Agents plugin**

AWS Agents is a plugin in the Claude plugin marketplace, listed at claude.com/marketplace/plugins/aws-agents. Its listing states the purpose in one sentence: "Build, deploy, and operate AI agents on AWS." The plugin delivers that help as a collection of skills, each aimed at a part of the work of creating and running an agent. This briefing covers the building side of the collection, meaning how an agent is started and how it is connected to tools and to other agents.

*Starting a project.* Scaffolding means setting up the initial structure of an agent. The AWS Agents skills scaffold agents with Amazon Bedrock AgentCore, and the listing names two options alongside it, Strands and LangGraph. A developer who begins a new agent with the plugin therefore works with AgentCore and uses one of those two.

*Giving the agent tools.* According to the listing, the plugin has skills for "connecting tools via Gateway and MCP." Gateway and MCP (the Model Context Protocol) are the two names it gives for this step.

*Coordinating several agents.* The plugin is not limited to designs with a single agent. It also carries skills for multi-agent orchestration and for A2A (agent-to-agent) orchestration, where orchestration refers to coordinating the work of more than one agent.

Taken in order, these skills run from an AgentCore scaffold in Strands or LangGraph, through tool connections over Gateway and MCP, to systems in which multiple agents work together on AWS.